**`betas=["inline-tools-2026-09-15"]` in the Python SDK**

`inline-tools-2026-09-15` is the beta header that permits defining a tool inside a message on the Claude Messages API. It also permits adding and removing tools by reference, which makes `mid-conversation-tool-changes-2026-07-01` unnecessary beside it. It is accepted on the Claude API, Claude Platform on AWS, Claude Models on Google Cloud (Anthropic managed) and Microsoft Foundry. In Python, with `tools` and `messages` already built, pass it like this:

```python
client = anthropic.Anthropic()

response = client.beta.messages.create(
    model="claude-opus-5-6",
    max_tokens=1024,
    betas=["inline-tools-2026-09-15"],
    tools=tools,
    messages=messages,
)
```